Which tools and integrations a recorded skill uses is a question that Claude answers itself. After a person records their screen while demonstrating a task in Claude Cowork, Claude builds a skill that repeats the steps, and during that build it determines the tools and integrations involved. This is how skills are produced through the Cowork option called Record a skill.